Locating the three planes in a YUV420 video buffer takes simple pointer arithmetic in the Qt code of the partner-built Zoom plugin's SDK wrappers guide:

```cpp
const unsigned char* yPlane = yuvData;
const unsigned char* uPlane = yuvData + width * height;
const unsigned char* vPlane = uPlane + (width * height / 4);
```

Y comes first, U starts `width * height` bytes in, and V starts `width * height / 4` bytes after U. The result is returned as a `QImage::Format_RGB888` image by the function `convertYUV420ToRGB(const unsigned char* yuvData, int width, int height)`.